# Troubleshooting an agent idea in the Agent SDK workshop

These entries cover problems that come up when choosing what to build in Anthropic's Agent SDK workshop (anthropics/agent-sdk-workshop). Tool categories are named groups of tools in the workshop's library, and sub-agents are the helper agents listed for an idea.

**The agent only looks things up.** The workshop's test asks for a judgment call, where evidence is weighed and something is decided, and retrieval alone falls short. Compare the Escalation router, which reads a ticket and decides which team or person owns it, using `support`, `knowledge` and the `classifier` sub-agent. Vendor review is another model: it evaluates a vendor proposal against internal criteria with `knowledge`, `verifier` and `classifier`.

**You cannot tell whether the output is good.** Pick a job that a human performs today, because that person's work shows what good output looks like. If someone at your company already guides new hires to docs, people and next steps, the Onboarding buddy covers that job with `knowledge`, `schedule`, `memory` and the `researcher` sub-agent.

**The agent has nothing to work from.** The data must exist in a place that tools can reach, for example a doc, a database or an API. The Data quality monitor shows the reach problem: it needs a `run_query` tool to run SQL against your warehouse, and that tool is not in the existing library, so you add it.

**The agent cannot notify anyone.** This is the gap listed for the Alerting sentry, which requires a new `send_notification` tool for a service such as Slack or PagerDuty.

**You are unsure whether to commit.** Recheck the three conditions: a human does the job, the data exists within reach, and a judgment call is involved. When all three are true, the workshop's advice is to build the agent.